Finding a past recording, getting a link to download it, and seeing which files a user has in storage are covered in Claude by three tools. Recordings are listed by `list_user_recordings`, a download URL comes from `get_recording_download_url`, and stored files are listed by `list_user_storage_files`. These three are included in the tool list that the Claude marketplace shows for the Restream plugin.